**`autoModeEnabled` and migrated scheduled tasks in Claude Desktop**

The `autoModeEnabled` setting, shown in the Enterprise Admin Console as **Allow Auto mode**, helps decide which permission mode a scheduled task has after it migrates to the console. A task that ran on Auto or in bypass permissions mode arrives on **Auto** if its tab offers that mode at the time the device migrates. In the Claude tab, Auto is offered only if `autoModeEnabled` is `true`. In the Code tab, Auto is offered unless `autoModeEnabled` is `false` or a managed Claude Code setting turns Auto mode off.